# Decision guide: picking a Claude Code hook event for session, context and turn tasks

A hook is code that Claude Code runs at a named event. There are around 30 such events in a session, matching moments in the agentic loop like the session starting, a prompt arriving, a tool being called and a turn ending. The hooks reference has the full list, but only a handful come up again and again. This guide covers the ones that concern the session, its context and the end of a turn.

**You want to prepare the environment when a session begins.** Choose SessionStart, which fires at the start and primes the environment. If the setup should happen only on fresh starts, use the `startup` source.

**You want to know which instructions were loaded.** Choose InstructionsLoaded. It fires whenever a CLAUDE.md or rule file loads, so it helps you audit what actually made it into context.

**You want code to run around compaction.** Compaction is the step in which a long conversation is condensed and much detail is dropped. PreCompact fires before it and PostCompact fires after it.

**You want to put information back into the conversation after compaction.** PostCompact has the tempting name but is the wrong choice. Use SessionStart with the `compact` matcher, since that hook's output is what gets back into the conversation.

**You want to keep Claude working until a condition holds.** Choose Stop, which fires when Claude wants to end its turn. Have the hook test the condition and exit with code 2 when it fails, which blocks the stop and signals that the work is not finished. When the moment you care about is a sub-agent finishing, use SubagentStop.